**I want our dashboard to show whether each customer's EFS access is live. What do I read?**

Retrieve the customer's user profile and display its EFS status. For Enterprise Frontier Safeguards (EFS, in beta) on Claude Models on Google Cloud (Google managed), the Python SDK call is:

```python
client = anthropic.Anthropic()
profile = client.user_profiles.retrieve(profile_id)
print(profile.programs)
```

The field is `programs.efs.status`, spelled `Programs.Efs.Status` in the C# and Go SDKs. A value of `active` means you can send that customer's requests. With `pending`, look again later. If you see `rejected`, EFS isn't available to that end customer.

This check is required after creating a profile, so make your send path depend on `active` as well as your dashboard.